While browsing a repository, a maintainer in a hurry finds a script that looks as if it uploads the package to the registry. He has an access token on his laptop and thinks running the script from his terminal would be the fastest way to ship a fix.

The repository is anthropics/anthropic-sdk-typescript, where the Anthropic SDK for TypeScript is developed, and its CONTRIBUTING.md rules this out: "Don't publish from your own machine." The script, `bin/publish-npm`, is only for the `Create releases` GitHub workflow. Having a token changes nothing, because the rule holds even with an `NPM_TOKEN` set in the environment. To release manually, he runs the `Create releases` GitHub action with the path of the package to publish, such as `.` or `packages/vertex-sdk`, which requires an organization or repository secret to be set up.